When an on-call engineer doubts Claude's first diagnosis and suggests a different cause, the incident loop in Anthropic's On-Call Kit calls for Claude to test that hypothesis against the data and report the result whether or not it holds. The first diagnosis comes from four steps: classifying the symptom, loading the reference file that matches it, looking in `lessons.md` for causes already known, and posting a grounded answer with links to evidence. Those steps are the instructions in the kit's `triage` skill.